**What gets dropped past 20 GB or 5,000,000 files**

Exceeding 20 GB of data, or exceeding 5,000,000 files, causes files to be dropped in whole sets when a user moves to a new device. A set is one project's files, one session's attachments, or one session's output files, and the set with the largest total goes first. An entire design or slide deck may be omitted as well, in which case the last screen names it. These two figures are the limits of the zip-file export in Claude Desktop on third-party (3P).